An engineering manager named Tomás reviews the add-ons his team asks to install. One developer wants a plugin for working with AppTweak's API, and Tomás has two questions before saying yes: what kind of tool is it, and has anyone confirmed who is behind it?

The Claude marketplace listing for the AppTweak API plugin answers both. It appears under two categories, Engineering and APIs. It also carries the Verified developer tier. In the marketplace, Verified plugins come from developers whose identity Anthropic has verified, so the label tells Tomás that Anthropic has confirmed the identity of the developer, which here is AppTweak. That definition concerns who the developer is. Tomás can check these details himself on the plugin's page, where the developer tier, the maker and the categories are shown together.